A deny rule can stop protecting an action, with no sign that anything changed, once self-hosted Claude Managed Agents runs 0.20.0. The cause is that this release gives some actions new names and divides others into narrower actions, and denying the old name leaves the new name undenied. People can then end up with more access than intended. The deployments affected are those that replace the built-in roles with their own authorization service, also called a policy engine, and that service needs updating before the servers are upgraded.